"Disclosure Requirements" is the third safeguard area in Anthropic's Guidelines for Organizations Serving Minors, which cover organizations that let minors interact directly with products incorporating Anthropic's API(s). It contains one rule: organizations must disclose to their users that they are interacting with an AI system rather than a human. Anthropic periodically audits organizations for compliance with the safeguards, including this one.